**Reference card: from driver outcome to what Claude reads**

In the beta computer toolset of Anthropic's Python and TypeScript SDKs, your driver operates the desktop and the SDK builds the `tool_result` from what the driver returns. This card lists each outcome.

| Outcome | What reaches Claude |
| --- | --- |
| `screenshot` or `zoom` returns `BetaScreenshotResult` | One image block |
| `cursor_position` returns `BetaComputerCursorPositionResult` | `X={x},Y={y}` |
| Another tool returns nothing | A short confirmation, such as `Clicked.` |
| Another tool returns one line of text | The confirmation, then that line in a separate text block |
| The driver raises `ToolError` (throws it in TypeScript) | The error's message |
| Your `confirm` approval callable refuses the call | An error result |

**Typed results.** Only three tools have them. In TypeScript, a `cursor_position` method that returns `{ x: 640, y: 360 }` produces the text `X=640,Y=360`, and a `screenshot` method returns an object with `data` and `mediaType: "image/png"`.

**Optional lines.** Suppose your `left_click` returns `The Save dialog opened.` Claude reads `Clicked.` first and your line after it. The returned line adds to the confirmation and doesn't replace it.

**Driver refusals.** Use `ToolError` when the input is something the driver can't run. Check the fields yourself and don't count on the SDK to do it. Claude can follow up with a corrected call.

**Permission refusals.** A call that `confirm` turns down doesn't end the run. For the `type` tool, the exact text is `The user did not grant permission to run 'type'. Do not retry it unless the user asks you to.`